**Making failures hard to miss in anthropic-sdk-python**

Because warnings are easily overlooked, Anthropic's Python SDK responds to conflicting parameters with an exception, and a warning is emitted only where nothing is being raised. Letting the reader identify the check that failed is a second goal: every failed check has a message of its own, and that message shows the actual value or type involved. Both rules belong to the guidance on raising errors in CLAUDE.md, the contributor guide of the anthropics/anthropic-sdk-python repository.